Data gathered for one purpose may carry usage rights that stop short of model training, so a proposal to train on it calls for checking what users were told at collection and which jurisdictions they are in. Fine-tuning on a company's own data shifts training data rights, output IP and vendor obligations, so it is routed to `/ai-governance-legal:vendor-ai-review` after asking what is in the training data and whether any is customer or employee data. Both rules belong to the `is-this-a-problem` skill in Anthropic's product-legal plugin, in anthropics/claude-for-legal.